`handle_item()`, `handleItem()` and `HandleItem()`, the Python, TypeScript and Go methods of `EnvironmentWorker`, along with the worker as a whole, materialize memory stores in a Claude Managed Agents self-hosted sandbox. They download a working copy of each attached store and keep it synced. Cloud environments work differently, because there Anthropic mounts a live FUSE filesystem. Self-hosted memory stores are not available on Claude Platform on AWS or Claude Models on Google Cloud (Anthropic managed).